**Naming a tool inside a web fetch filter**

When a web fetch tool filter in the Claude API beta Messages endpoint has to point at a particular tool, it does so with a small object placed in the filter's `tools` list. That object carries the tag `"tool_reference"` and the tool's name as a string:

```
type: "tool_reference"
name: string
```

One rule applies: the request that contains the filter has to declare that tool in its own `tools[]`. This entry type is called `BetaWebFetchURLSourceToolReference`.